`session.id`, read from the object that `client.beta.sessions.create` returns in the Ruby SDK's beta namespace, identifies a Claude Managed Agents session and also completes its trace link. Appending it to `https://platform.claude.com/workspaces/default/agents/sessions/` gives the address. The word `default` in that path is correct for an API key in the Default workspace. For a key in any other workspace, swap `default` for that workspace's ID.

```ruby
# session was returned by client.beta.sessions.create
puts "Trace: https://platform.claude.com/workspaces/default/agents/sessions/#{session.id}"
```